On Monday morning, an engineering manager at a game studio finds that something in the team's Amazon Web Services (AWS) account differs from how it stood on Friday. An AI agent was working there over the weekend, and he wants to know which requests it sent.

The agent was connected through the AWS MCP Server, a managed server that gives agents access to AWS through MCP. CloudTrail logs all API calls made through this server, and the purpose of that logging is audit visibility, meaning that someone can review afterwards what was called.

His next step is therefore to look at the CloudTrail logs. Since the logging covers all API calls and not a selection of them, any AWS API call that the agent executed through the AWS MCP Server is recorded there.